To tell Claude that a tool should wait until some input is known, write the condition into the tool definition itself. A customer lookup that needs a username can carry the sentence "Only call this tool once a user has provided you with their username". The place for that sentence in the Claude API is the tool's `description` field. The `get_customer_info` tool in the Claude Cookbook notebook "Tool choice", published May 15, 2024, does this, and its system prompt states the rule a second time: "Do not call the get_customer_info tool until a user has provided you with their username."